**Q: Hi! I want a setup wizard for my Claude Code plugin, where a command asks a few things and then configures everything. How should I lay out the command file?**

The command-development skill in the plugin-dev plugin offers a basic interactive command template with four steps. Step 1 gathers configuration with the AskUserQuestion tool, and the command's Markdown spells out each question's header, question text, options and any multiSelect setting:

```markdown
**Question 2 - Environment strategy:**
- header: "Environments"
- question: "How many environments do you need?"
- options:
  - Single (Just production)
  - Standard (Dev, Staging, Production)
  - Complete (Dev, QA, Staging, Production)
```

Step 2 processes the answers that come back. Step 3 generates a configuration file from them. Step 4 confirms that the configuration was created and guides the user on next steps.